**Five mistaken assumptions about the EFS bucket Terraform setup**

Enterprise Frontier Safeguards (EFS) can keep retained data, transcripts and review files in one Amazon S3 bucket in a customer's AWS account. A Terraform file builds that bucket along with its KMS key and seven IAM roles. These beliefs about it are wrong.

**"The version printed in the docs is ready to run."** It is a reading copy. Anthropic's AWS organization ID has been swapped for the placeholder `o-xxxxxxxxxx`. The deployable file is the one issued by the Claude Console.

**"Any AWS region is acceptable."** The roles trust an Anthropic account that exists only in the standard regions. In AWS GovCloud (US), China or another separate part of AWS, the apply ends having created nothing. It also stops when `AWS_REGION` or the AWS profile points somewhere other than the `region` variable.

**"The bucket name only has to be free in my account."** A name already taken in anyone's AWS account stops the apply before anything is built.

**"Whoever runs Terraform presses Test setup."** That does not hold when the bucket belongs to a customer of a company that offers Claude. The company registers the bucket and presses "Test setup". The customer's part is to supply its AWS account ID, bucket name and region beforehand, run the apply, and report back when it has finished.

**"`prevent_destroy` makes the bucket impossible to lose through Terraform."** The key, the bucket, its settings and its policy contain this block:

```hcl
lifecycle {
  prevent_destroy = true
}
```

Terraform therefore rejects plans that delete or replace them, `terraform destroy` among them, but only while their blocks are present in the file. Delete a block and the following apply destroys what it described. To hand the resources off intact, run `terraform state rm` on each of them first.